**Clicking through a legacy school system on Bedrock**

A school district's scheduling software has no API, so a contractor built an agent that operates its screens. The agent runs Claude Sonnet 5.5 on Amazon Bedrock with the computer use tool `computer_20251124`. The contractor plans to change only the model to Claude Sonnet 5.6 and leave the rest as it is.

That plan would fail. Claude Sonnet 5.5 accepts `computer_20251124` on Amazon Bedrock, but Claude Sonnet 5.6 returns a 400 error for it. Computer use on Claude Sonnet 5.6 requires the toolset `computer_toolset_20260801`.

The migration has two parts: move from the tool to the `computer_toolset_20260801` toolset, and update the agent loop, the code that carries out the model's actions. Because this fix changes the tools, it belongs in new conversations. On Claude Sonnet 5.6, changing tools ahead of a returned thinking block causes a 400 error by default.